# The persistent tool workflow in MCP SEP-2322

SEP-2322, "Multi Round-Trip Requests," is a Standards Track proposal for the Model Context Protocol (MCP), created on 2026-02-03 and now in Final status. It is preserved as a historical record of the design as accepted. Later protocol changes are not reflected in it, and the current MCP specification is authoritative.

For persistent tools, the proposal builds on MCP Tasks. Tasks already offer a way to say that more information is needed: the `input_required` task status tells the client that the server cannot finish processing the task without additional input.

The workflow has six steps:

1. The server sets the task status to `input_required`, and it can pause processing at this point.
2. The client calls `tasks/get` and learns from the status that more information is needed.
3. The client calls `tasks/result`.
4. The server returns an `InputRequests` object.
5. The client calls `tasks/input_response` with an `InputResponses` object and the `Task` metadata field.
6. The server resumes processing and sets the status back to `working`.

Asking for input does not end the operation that the client originally requested, such as a tool call. The proposal reasons that Tasks are likely to run longer, have state associated with them, and probably cost more to compute. The server therefore continues the same operation once the necessary information arrives.

The workflow as presented relies on the client polling `tasks/get` to notice status changes. It uses none of the optional Task Status Notifications, but SEP-2322 does not preclude their use.